**What exactly does the marketplace archive validator want? I have the zip my Git host generated, with everything inside one top folder.**

That layout is accepted. `validate_archive` in the Claude Enterprise Plugins API allows the contents to sit at the root or to be wrapped in one folder, as a Git host's download produces. The file must be a `.zip` of the marketplace directory, at most 32 MB, compressed only with DEFLATE or STORE.

Send it as `multipart/form-data` with exactly one part, `archive`, as a file part with a file name. No other form field is accepted. In the Python SDK:

```python
client = anthropic.Anthropic()

with open("marketplace.zip", "rb") as archive:
    report = client.organization.plugin_marketplaces.validate_archive(archive=archive)

print(f"valid: {str(report.valid).lower()}")
```